People looking in the Claude Marketplace for a way to build, manage and run an app or a website will find Lovable listed for that purpose. Its category there is app building platform, and it is marked as powered by Claude. The claim that anyone can use it to build, manage and run apps or websites comes from Lovable's own marketplace listing.